Getting access is the first part of setting up Enterprise Frontier Safeguards (EFS, in beta) on Claude Platform. It turns on the Compliance API for the organization, but it doesn't turn EFS on for any workspace. The organization can't undo this step by itself. To have access removed, it contacts its Anthropic account team.